**We connected a Slack Enterprise Grid after I wrote our Claude Tag audit job. Does the job need changes?**

It needs one more listing step. When an organization has connected a Slack Enterprise Grid, a full audit through the Claude Tag API (beta, Claude Enterprise organizations only) also lists the channels stored under the Grid's ID. Keep the existing per-workspace calls to List Slack Channels and add the Grid's channels to the results.

Two Grid gaps remain. Grid workspaces that aren't set up aren't listed, so check claude.ai for those. In a channel shared across Grid workspaces, Claude might use only your Slack defaults (the organization-wide values set in claude.ai), whatever the API returns.